**Does Anthropic Human Review keep running on an Enterprise Frontier Safeguards workspace?**

*My plan was to enable EFS and leave Anthropic's reviewers handling flagged cases, since we haven't assigned anyone internally. Can I keep that setting on?*

No. Enterprise Frontier Safeguards (EFS), in beta on Claude Platform, always runs with Anthropic Human Review off. When you save the EFS selection for a workspace, the Claude Console switches Anthropic Human Review off for that workspace.

The review work then belongs to your organization. Anthropic may send you Safety Cases, and your team is responsible for reviewing any that arrive. Your plan therefore needs a named owner: decide which people on your team will review Safety Cases as part of setting up the workspace.